`JsonValue.from(...)` is the most straightforward way to create a `com.anthropic.core.JsonValue` in the Anthropic Java SDK for the Claude API. It accepts `null`, booleans, numbers and strings as primitives. A `List` becomes a JSON array, a `Map` becomes a JSON object, and the two can be nested arbitrarily.

```java
JsonValue nullValue = JsonValue.from(null);
JsonValue booleanValue = JsonValue.from(true);
JsonValue numberValue = JsonValue.from(42);
JsonValue stringValue = JsonValue.from("Hello World!");
JsonValue arrayValue = JsonValue.from(List.of("Hello", "World"));
JsonValue objectValue = JsonValue.from(Map.of("a", 1, "b", 2));
JsonValue complexValue = JsonValue.from(Map.of("a", List.of(1, 2), "b", List.of(3, 4)));
```